**The life of a workflow run thread, from creation to archive**

In Claude Managed Agents (beta, header `managed-agents-2026-04-01`), an agent with dynamic workflows can start a *workflow run*, and the run does its work on session threads. A thread is a context-isolated event stream with its own conversation history.

*Creation.* The server creates a run's threads as the workflow needs them. Each has the ordinary `type`, `session_thread`, and none counts toward the 25-child-thread limit.

*Work.* A client can list, read and stream the thread like any child thread. It cannot send the thread input or interrupt it by ID. To stop a run's threads, the client asks the agent to stop the run. The thread's `session.thread_created` and `session.thread_status_*` events are cross-posted to the primary thread and its thread webhooks are sent, but its message events are not cross-posted. The `session_thread_id` on a status event shows whether it belongs to a run thread or to the primary thread.

*Idle periods.* Status `idle` is not final, because the thread can still continue.

*Archive.* The server archives the thread no later than the end of its run, and may do so as soon as the thread returns its result or the run finishes with it. A thread that is still running or waiting on the client at that moment is stopped first, and any call from it that still awaits the client's answer is void. The archived thread has status `terminated`, and `session.thread_status_terminated` on the primary stream marks it done. That event doesn't say whether a result was returned, and no event records the result to the workflow.

Clients have no need to archive these threads. An attempt while the run is open returns a 400 with `error.details.error_code: "workflow_run_open"`, unless the server has already archived the thread.